**Getting `Not connected. Call connect() first.` from ClaudeSDKClient in Python. I already created the client, so why?**

Creating the object doesn't connect it. The Python Claude Agent SDK raises a `CLIConnectionError` with that message whenever you call a `ClaudeSDKClient` method while no connection is open. That covers calls made before the client has connected and calls made after it has disconnected.

You can connect explicitly before any other client method:

```python
client = ClaudeSDKClient()
await client.connect()
```

Or you can open the client as an async context manager, which connects on entry:

```python
async with ClaudeSDKClient() as client:
    ...  # call client methods here
```

If you already do one of these, look for a method call that runs after the client has disconnected.